**Q: I'm adding a repo to a Bundle's `repositories` list through the Claude Tag API and getting a 400 with `repository_read_only`. What triggers that?**

In the beta Claude Tag API, a Bundle grants access to repositories, and a request can carry two lists: `repositories` and `read_only_repositories`. The HTTP 400 error `repository_read_only` comes back when two conditions hold together. An entry you added to `repositories` would raise read-only access that the Bundle grants, and your request leaves `read_only_repositories` out.

The error's details are a `BetaRepositoryReadOnlyErrorDetails` object. Its `repositories` field is an array of strings holding each offending entry exactly as you sent it, in the order you sent them, so you can match the entries against your request.